**A compact overview of sessions in the shell**

Full session objects carry usage, resources, agent configuration and more, which is a lot to scan when the question is only which Claude Managed Agents sessions exist, what they are called, what state they are in and when they were created. Those four fields can be selected from the paginated session list and printed as JSONL with the `ant` CLI:

```sh
ant beta:sessions list --transform '{id,title,status,created_at}' --format jsonl
```